**Q: I assumed thinking on the Claude API was a plain toggle that leaves the rest of my request alone. Is that right?**

That picture is too simple. Configuring thinking on Claude Platform covers more than whether it is used. One additional piece is display defaults, which are part of the thinking configuration, so you should know them before deciding what your application expects back. Another piece is a set of limits that apply to a request specifically when thinking is in use. That means the remainder of your request has to respect constraints tied to thinking. Before you add thinking to an existing integration, check both topics on the Thinking configuration reference page, which covers them together with the `thinking` request field.